**Q: To save time, can I group customers by corporate family and look up only the parent on Anthropic's ZDR eligibility list?**

That shortcut gives wrong answers. Each legal entity gets its own check against Anthropic's zero data retention (ZDR) eligibility list, and that includes subsidiaries and government agencies. A parent company's match doesn't extend to related entities unless Anthropic confirms it in writing.

Suppose you serve Claude to a holding company and to two of its subsidiaries, and the holding company is on the list. You still compare each subsidiary's legal name and primary domain with the list separately. Without Anthropic's written confirmation, you can't treat a subsidiary as eligible on the strength of its parent's entry.